**Q: Need the server to push updates to my Claude Code plugin in real time. WebSocket is the MCP type for that, correct?**

Correct. A WebSocket Model Context Protocol (MCP) server provides real-time bidirectional communication, and the mcp-integration skill in Anthropic's plugin-dev toolkit lists push notifications from the server as one of its use cases. The others are real-time data streaming, persistent connections and low-latency requirements.

Configure it with `"type": "ws"`, a `url` and `headers`. The skill's example uses a `wss://` address and a bearer token:

```json
{
  "realtime-service": {
    "type": "ws",
    "url": "wss://mcp.example.com/ws",
    "headers": {
      "Authorization": "Bearer ${TOKEN}"
    }
  }
}
```